A code channel in Claude Tag is a Slack channel dedicated to one piece of work. For Federated agent access, it can carry its own identity-token subject, the `sub` claim that names the agent, and that subject can differ from the one used by the channel where the work was started. An admin finds it on the code channel's own page in the console, or reads it from their logs.